A revision has arrived, and you need to know whether it fixes what the previous review flagged. Say when that previous review took place. The timeframe matters because of how Claude Tag finds past work in Slack: it lists earlier sessions from the channel and reads through them. A request for this comparison covers the fresh check, the look back, and a report of the differences:

```text
@Claude review the updated vendor agreement against the checklist, then compare with what the review in this channel found last month and post what changed.
```